**Your tunnel install has a custom name**

Say a compromised MCP tunnel in Claude Enterprise was installed under the name `tunnel-east`. Every step and command for that install needs `tunnel-east` substituted for the default, so the pod check after stopping the stack becomes:

```bash
kubectl -n tunnel-east get pods
```

The substitution is needed because, unless a step states something different, the Helm commands in the compromise response are written for `values.yaml` and for an install called `mcp-tunnel`.